`/written-consent` is a skill in the corporate-legal plugin of Anthropic's claude-for-legal repository. At runtime it searches the user's repository of executed written consents, which can be a folder path, Google Drive folder, SharePoint library or Box folder, for the closest prior consent. It uses that consent as the substantive starting point, including resolution language already approved for that type of action. A user with no centralized repository uploads 3–5 prior consents for format learning instead; the skill still works but has no precedent search until a repository is set up.